A day with no spending doesn't disappear from the Claude API's legacy cost report. It still gets its own time bucket, with nothing in `results`. Buckets from `GET /v1/organizations/cost_report` run from oldest to newest, one for each `bucket_width` interval. A bucket includes the instant in `starting_at` and excludes the instant in `ending_at`, and both are RFC 3339 timestamps. All of these buckets sit in the `data` array of the response object, whose type is `BetaCostReport`.